**Database connection strings in a self-hosted Claude Managed Agents upgrade**

A connection string tells the server how to reach its PostgreSQL database, either as a URL or as `key=value` pairs. The rules here hold no matter which release you upgrade from, and the server starts only when every string obeys them.

Begin with the address. The host has to be named somewhere: in the string, in its PostgreSQL service file, or in `PGHOST`. For ports, supply one port in total or one for each host.

Credentials have tighter limits. A username can't contain `:`. A password has three permitted places: after the username in a URL, in the `password` key, or in `PGPASSWORD`. The text `password=` must not appear inside some other value. In the `key=value` form, quoting depends on position. When another key comes after `password` or `sslpassword`, wrap the password in single quotes and put a backslash before any quote or backslash it contains.

```text
password='it\'s-secret' sslmode=...
```

This fragment quotes the password because `sslmode` follows it, and it escapes the apostrophe.

URLs can state a value twice, once in the main part and once in the query that follows the `?`. The query must not disagree with the rest of the URL about user, password, host, port, or database. Resolve a disagreement by keeping the query's value and deleting the other one.

Two rules concern connection security. TLS is configured with `sslmode`, not `ssl`. The setting `channel_binding=require` has to be removed when the login uses a token or any other method that isn't a SCRAM password.